**`title`, `readOnlyHint`, and `destructiveHint` in directory connectors**

`title`, `readOnlyHint`, and `destructiveHint` are the tool annotations that Anthropic requires on MCP connectors submitted to its directory. Every tool must include a `title`, along with whichever hint applies:

- `readOnlyHint: true` for a read-only tool
- `destructiveHint: true` for a tool that modifies or deletes data

The rule covers each tool that the server exposes. Note that `destructiveHint: true` is for tools that modify data as well as for those that delete it.